**Q: We have a self-tuning setup where the agent edits its own agent definition and environment through the Claude API, then runs a deployment. Will that survive in a `limited` sandbox?**

No. From a `limited` cloud sandbox in Claude Managed Agents (beta), calls that create or update agents, sessions, environments or deployments fail, and so do calls that run or unpause a deployment. Owning the key changes only the status code: the session's organization's key gets 400, while another organization's key gets 400 or 403. These errors reach sandboxes in stages from December 14, 2026, so your loop may keep working for a while. Move the update and run calls out of the sandbox regardless.